**Help! On my Mac, installing the Python SDK for Claude Platform on AWS dies with `externally-managed-environment`. What did I break?**

That message is the PEP 668 error, which `pip install` can raise on macOS with Homebrew Python and in other externally managed Python environments. It comes from the Python environment you are installing into. The fix is to create a virtual environment, activate it, and then repeat the install:

```bash
python3 -m venv .venv && source .venv/bin/activate
pip install -U "anthropic[aws]"
```

The first line makes a `.venv` directory and switches your shell to it. The second installs the Anthropic SDK with its `aws` extra, which you need for `AnthropicAWS`, the beta Python client for Claude Platform on AWS.